**Q: I've managed search campaigns for years, and I'm wondering whether Adspirer Advertising Agent just looks up keywords or can actually put campaigns live. Which is it?**

It does both, according to its Claude marketplace listing. On the research side, the Adspirer Advertising Agent plugin can look into keywords with live CPC (cost per click) and search volume figures. On the execution side, the listing says it can launch campaigns and optimize them, and it names three kinds: PPC (pay-per-click), paid social and retail media. A search specialist could thus use it from Claude to check what a keyword costs per click and how often it is searched, then launch a PPC campaign and optimize it afterward.